**When Claude Desktop seems to apply the wrong SSH allowlist**

Suppose an administrator expects one set of permitted SSH hosts, yet a device running Claude Desktop behaves as though it has another. One thing to check is whether that device moved to an admin console organization. The other is the origin of the setting itself, meaning the configuration source that is actually providing `sshHostAllowlist` to the device.